**I've built a few graph pipelines before. My impression was that the knowledge graph guide in Anthropic's claude-cookbooks only has Claude pull out named entities. Is that all it covers?**

No, that is one task of four. The Knowledge Graph Construction with Claude guide in the claude-cookbooks repository applies Claude to what it calls "the classical KG construction tasks", where KG is short for knowledge graph. Those tasks are named entity recognition, relation extraction, entity resolution, and entity summarization. So besides finding the entities in unstructured text, Claude is also used to extract the relations among them, to resolve them (working out which mentions refer to the same thing), and to summarize them.